**Acting on figures that Claude read from a picture**

Before a system acts on a value that Claude Sonnet 5.6 extracted from a photographed meter or label, the reading should be reviewed and verified, and the need grows when the stakes are high. If the job tolerates no error at all, or the analysis is sensitive, running Claude unattended is ruled out. What such deployments of Claude vision require, on any Claude model, is human oversight.